Diagnosing `` `tool_result` blocks must come before other content `` in the Claude Messages API takes two checks. This 400 error concerns a late result, a `tool_result` sent after an async call's running result (`status: "running"`). First, inspect the `user` message that contains the late result. If text or an image precedes it there, move that message's `tool_result` blocks to the front. Second, inspect any `user` message directly before it, which the API merges with the next one. Content found there should be moved after the results or dropped.